Lena builds mobile apps and has her own Anthropic API key set up from weekend projects. Her employer now routes Claude Code through a company gateway, and she wonders whether work sessions will present her personal key there.

While Claude Code in a terminal uses the connection configured in the Enterprise Admin Console, the developer's own Claude login or API key doesn't go to the gateway.

That holds only while the connection is in use. If Claude Code can't use the gateway or base URL, for example because the **Helper script** is missing from her computer, the session uses the provider and credentials set on the computer. Those can be Lena's own login or key, even when `ANTHROPIC_BASE_URL` is the gateway's address. Running `/status` in Claude Code names the setting that prevents the connection.